`user_profile` is the Zoom classic OAuth scope described as "View your profile information". Five APIs are associated with it in the classic scopes reference of the Zoom plugin for Claude (anthropics/knowledge-work-plugins): Get a user, Get a user's token, Get user permissions, List user schedulers and List user assistants. The name has no `:read` or `:write` suffix.